Finance at a company that sells a greenhouse-monitoring assistant finds Claude charges on its own account that should have gone to a grower. An engineer traces them to a job whose client sent the company's API key in place of the grower's token.

The grower is a customer under Linked billing (Claude Platform OAuth, beta). Once a request leaves with the API key, what it carries determines who pays:

| Request carries | Result |
|---|---|
| `anthropic-user-profile-id` header and `bill_to: "user_profile"` | Fails, or bills the customer that the header names |
| Only the header | Billed to the developer |
| Neither | Billed to the developer |

To keep this from recurring, the job sends the header, `billing_policy` with `bill_to: "user_profile"`, and the `user-profiles-billing-2026-10-01` beta header on every request.